A property management firm has tried out a dozen tenant-helpdesk bots, and its developer wants to clear away the ones that lost. She types `client.beta.agents.` in her Python editor, looks for a removal method in the autocomplete list, and finds none.

Nothing is missing from her install. In Claude Managed Agents (beta), an agent is a saved configuration, and the SDKs give it no `delete` method. Session Threads share this trait. For both resources, `archive` is the only way to retire one:

- Python and TypeScript: `client.beta.agents.archive`, `client.beta.sessions.threads.archive`
- Go: `client.Beta.Agents.Archive`, `client.Beta.Sessions.Threads.Archive`

She should check each bot before making the call. Archiving an agent is permanent: it turns read-only, new sessions can't reference it, and no unarchive operation exists.